With staging environments and reverts as her usual safety net, a developer at a textile mill expects to learn a new safeguards feature by clicking through it for the mill's Claude defect-report summarizer.

Enterprise Frontier Safeguards (EFS), in beta on Claude Platform, calls for a plan first, since some choices are irreversible; attaching a customer-managed key, for example, is permanent. Before opening the Claude Console, she writes down:

- which workspaces will use EFS
- how protected health information (PHI) is kept out, as EFS must not receive it
- which steps can be undone, and what else each one changes
- where the storage bucket will be and what the cloud provider will bill
- who is needed: a cloud admin, an Organization Admin and reviewers